For a monthly report, Hana, an operations lead at a game studio, wants to separate budget increases that someone decided on from those the system granted on its own. She has been tracking the difference in a side spreadsheet.

The `resolution` field of a spend limit increase request records this. When her tool calls the Claude API's beta Approve Spend Limit Increase Request endpoint, `POST /v1/organizations/spend_limit_increase_requests/{spend_limit_increase_request_id}/approve`, the response includes:

```json
"resolution": {
  "type": "decision"
}
```

`decision` is the variant for a request resolved in some way other than automatic approval. It covers an approve or deny call to the API, an admin's action in claude.ai, and an action by Anthropic, so it does not by itself mean the API was used or that the answer was yes; `status` tells approved from denied. Automatic approvals use a separate variant, and `resolution` is `null` while a request is pending.